**Strict, flexible or optional: a compatibility chart for result rows**

How much freedom does a runner have when writing `results.jsonl`? In eval hill-climbing (`/claude-api hillclimb`), a Claude-powered app is rerun on a fixed eval every round, and a report adapter reads the rows. The chart applies to the default directory layout.

| Item | Status | Rule |
|---|---|---|
| Case identifier | Flexible | `prompt_id`, `id` and `case_id` are all understood. |
| `metrics` list in `_state.json` | Optional | If missing, it is inferred from the union of grade keys. |
| Perf keys, e.g. `latency_s` | Strict | Read by exact name, with no alternative spellings. |
| Line granularity | Strict | One line for each (case, rep) pair, a rep being one run of the case. |
| Write timing | Strict | Append as each case completes, so a crash spares finished work. |
| `attachments` | Optional | A list of `{kind: "image"\|"file"\|"url", ref, alt?}` shown beside the prompt. |
| `meta` | Optional | Any dict; it appears in the transcript header. |

Consider a runner for a photo-captioning eval that emits this line (abbreviated):

```json
{"case_id": "case_04", "rep": 1, "grade": true, "latency": 9.1,
 "attachments": [{"kind": "image", "ref": "baseline/inputs/case_04.png", "alt": "input photo"}],
 "meta": {"batch": "outdoor"}}
```

`case_id` is accepted, and the image is rendered in the full viewer (the lite report does not render attachments, so the `ref` stays relative to the flow root for opening by hand). The `latency` key is the defect: it must be renamed `latency_s` to be read as latency. If the runner also buffers its lines until the whole run ends, that needs changing to an append per case.